**Tuning the compaction threshold for cost**

*Finance wants our Claude Fable 5.1 bill lower. I set compaction to trigger very early, figuring shorter context is always the better deal. Agree?*

Test that before committing. On Claude Fable 5.1, a prompt cache read costs $0.25 USD per million tokens, which is 2.5 percent of that model's input price. The figure belongs to this model: cache read prices differ across models. With cached history that cheap to reread, compacting early (shrinking the conversation into a summary) to save money can be the wrong trade between cost and intelligence. Experiment with later compaction points on your Claude Fable 5.1 workload and compare both spend and quality.